The teaser skill in the Investment Banking plugin of Anthropic's anthropics/financial-services repository states what a sell-side teaser is for: "The teaser's job is to generate interest, not close a deal". It therefore advises keeping the anonymous one-page summary tight and compelling. The skill adds that less is more, and that a good teaser makes buyers want to sign the NDA (non-disclosure agreement) to learn more.